**Does Workbench need credits too, or just the API?**

Both need them. Workbench has the same requirement as the Claude API: your Claude Console organization must have usage credits added to its balance before you can use it. Usage credits are bought in advance as a form of prepaid billing. If you've only created the organization so far, supply the requested details about your organization and what you plan to use Claude for, enter your payment information, and fund the account. That step covers the credit requirement for Workbench as well as for the Claude API.